A styled title and a header background on a generated PDF need two kinds of drawing: text with a position, size, font and color, and a rectangle with a position, width, height and color. Each color is built by the `rgb()` function, as in `rgb(0.2, 0.2, 0.8)` for the title and `rgb(0.9, 0.9, 0.9)` for the header. Anthropic's PDF skill reference in anthropics/skills draws both with pdf-lib's `page.drawRectangle` and `page.drawText`.

```javascript
const { width, height } = page.getSize();
const helveticaBold = await pdfDoc.embedFont(StandardFonts.HelveticaBold);

page.drawText('Invoice #12345', { x: 50, y: height - 50, size: 18, font: helveticaBold, color: rgb(0.2, 0.2, 0.8) });
page.drawRectangle({ x: 40, y: height - 100, width: width - 80, height: 30, color: rgb(0.9, 0.9, 0.9) });
```